**Which endpoint gives me my organization's token usage split by dimension?**

In the Claude API's beta organization analytics, that is the endpoint named "Get Token Usage By Dimension". It is a GET request to this path:

```
GET /v1/organizations/analytics/usage
```

The endpoint returns token usage across a date range, broken out by dimension. It belongs to the beta part of the Claude API reference, under organization analytics. Among its related types are `BetaAnalyticsUsageGroup`, which holds the dimension values that a usage row is broken out by, and `BetaAnalyticsUsageMetrics`, which holds the token usage of one row.